**Minimal 400 handler for the Compliance API?**

A 400 Bad Request from the Claude Compliance API normally means the request was syntactically valid, but a parameter or header was rejected or the API is not enabled. Fix what the message names, then resend. Two codes in `error.details.error_code` change that: `transcript_page_read_limit_exceeded` (a page of a session's transcript is too large to read) means the same request must not be resent, and `api_key_not_restricted_to_organization` means you need a new key. In Python, with `body` as the parsed JSON response:

```python
error = body["error"]
code = (error.get("details") or {}).get("error_code")

if code == "transcript_page_read_limit_exceeded":
    action = "do not resend the same request"
elif code == "api_key_not_restricted_to_organization":
    action = "create a new key"
else:
    action = "fix this, then resend: " + error["message"]
```